**Where in a Messages API error response is the machine-readable reason for a linked billing refusal? I want to switch on it.**

On `/v1/messages`, Claude API linked billing (beta; it bills a request to a customer's linked Claude organization) puts the code in `error.details.error_code`. The request ID comes in the `request-id` header. A refusal looks like this:

```json
{
  "type": "error",
  "error": {
    "type": "billing_error",
    "message": "...",
    "details": {
      "error_code": "linked_organization_spend_limit_reached"
    }
  }
}
```

Your switch needs a fallback, because the linked billing `401` and `503` errors carry no error code. Identify those on `/v1/messages` by the HTTP status together with `error.type`.